**Q: When the CAD model can't compute something like mass for a variant, I'd normally just put zero as a placeholder. Is that what Claude for Manufacturing does?**

No. In the variant manifest produced by the plugin's design-space-explore skill, the `properties` field holds whatever the model could compute, and a value it couldn't compute is left absent, never set to zero. A zero placeholder is indistinguishable from a real measurement. A variant recorded with `mass: 0` reads as massless, so on a weight criterion where lower is better it would win outright. The skill calls that "exactly the wrong outcome for a variant nobody could actually measure."